**I'm naming the types in my client code. What kind of object comes back when I fetch an organization invite by ID from the Claude API?**

You get a `BetaOrganizationInvite` object. That is the return type of Get Invite, the Claude API endpoint at `GET /v1/organizations/invites/{invite_id}`, which sits in the beta organization part of the API reference.

Don't confuse the object's name with the value of its `type` field. In the example 200 response, the JSON carries `"type": "invite"`, while `BetaOrganizationInvite` is the name of the returned object. The same example shows the invite's `id`, `email`, `role` and `status`, among other fields.